**Comparison: web chat campaign launch and Smart Embed CRM integration in Zoom Contact Center**

The partner-built Zoom plugin in Anthropic's knowledge-work-plugins repository describes two Zoom Contact Center scenarios that begin by loading something into a page and then reacting to events. They serve different goals.

**Purpose.** The web chat campaign launch lets a product team control targeting in admin, with no code redeploy. The Smart Embed CRM integration puts the Contact Center softphone inside a CRM, with screen-pop and contact lookup.

**What gets loaded.** The campaign scenario adds the campaign web tag script. The CRM scenario loads the Smart Embed iframe.

**What comes next.** Campaign code waits for `zoomCampaignSdk:ready`. Smart Embed code handles postMessage events, and the scenario names `zcc-init-config-request`, search, resize and engagement events.

**What the integration does.** Once the ready signal has arrived, the campaign integration calls `open/show/hide/close` programmatically as needed. The CRM integration returns contact search results and routes the screen-pop in the CRM.

**Engagement events.** Both scenarios handle them. In the campaign flow they are listened for so that the integration can feed analytics and make CRM writes. In the Smart Embed flow they are one kind among the postMessage events to be handled.

**The CRM's role.** For the web chat campaign, the CRM is a place that engagement data is written to. For Smart Embed, the CRM is the host of the softphone and the place where the screen-pop is routed.

**Version caution.** Only the Smart Embed scenario ends on a versioning step: feature flags are to be kept aligned with the Smart Embed version path.